While writing a runbook for a genealogy website's research agent, a support engineer finds "8 MiB" in two separate notes from a colleague and suspects a copy-paste mistake. One note is about rejected calls, and the other is about storage. The agent runs on self-hosted Claude Managed Agents and searches parish records through a Model Context Protocol (MCP) server, which gives agents tools for other systems.

Both notes are right, because the same figure plays two roles:

- **Refusal threshold:** an MCP response over 8 MiB is refused by the self-hosted server, and the model reads an error instead of the result.
- **Storage ceiling:** 8 MiB is the most that the server stores of an MCP tool result. Lowering `mcp.max_result_bytes` in the MCP server settings stores less.

The runbook needs one more line: long results are shortened, so the model might read only part of a stored result.